Claude is off in a manufacturing firm's quality-control Slack channel, and nobody on the team remembers turning it off. Fatima, the DevOps engineer, needs to find which layer of configuration the on-or-off value comes from.

She manages the channel with `anthropic_beta_claude_tag_slack_channel`, the Anthropic Terraform provider's resource (public beta) for a Slack channel set up for Claude Tag. Its read-only `sources.enabled` gives the settings level that `enabled` comes from, with one nested attribute per level:

- `default`
- `slack_channel`
- `slack_default`
- `slack_grid_channel`
- `slack_parent_channel`
- `slack_workspace`

Some levels carry identifiers that help her trace the value. `slack_channel` and `slack_parent_channel` each hold a `slack_channel_id` starting with `slch_`, and `slack_workspace` holds a `slack_workspace_id` starting with `slws_`. If the workspace stores `false`, setting `enabled = true` in the channel's `settings` turns Claude on there anyway.